Live applications built on Claude 3 models could incorporate image inputs alongside tools, according to what Anthropic published on May 30, 2024. The company's wording was "Tools also work with images." This image support was one of the developer features, together with streaming and forced tool selection, that accompanied the general availability of tool use.